A landscaping company owner has thirty applications for a crew lead and keeps noticing that her gut favors some people for reasons she can't name. She wants to know what Claude will actually count when it ranks them.

The hiring-screener skill in Anthropic's small-business plugin (GitHub repository anthropics/knowledge-work-plugins) answers this with its fair-screening rule: "Score only against the rubric." The rubric is the set of skills, experience and requirements stated in the job post. Nothing else enters the score.

For her posting, that means Claude weighs each applicant against what she wrote down as needed for the crew lead job. A detail that the post never asked for earns no points and costs none, however much it stands out on the page. The plugin assists with hiring workflows but does not provide legal or HR advice.